# Review notes on a Claude Security rollout plan

A platform team on an Enterprise plan drafted a plan for adopting Claude Security, the vulnerability scanner that is currently in beta. The reviewer's comments follow each proposal.

**"Put nine repositories in one project: six to scan and three shared libraries as context."**
This exceeds the limit. A project holds up to eight repositories, and the count includes both in-scope repositories, where findings are reported, and context-only ones, which Claude reads during scans without reporting findings. Drop one, and manage the list on the project's Resources tab.

**"Include the 60 GB assets repository."**
Remove it. Claude Security doesn't support repositories over 50 GB.

**"Scan the whole 12 GB monorepo so that Claude sees everything."**
Set a folder scope on it, and exclude folders that don't need coverage. Scoping does not hide the remaining code, since Claude can still draw context from the rest of the codebase as needed.

**"Reserve fifteen minutes to watch the first scan."**
The first scan, known as the baseline, takes anywhere from several minutes to hours according to repository size. Leave the page and let it run. Anyone with email notifications for Claude Security enabled is emailed when the scan completes and has new findings.

**"Expect a nightly rescan and plan triage around it."**
There is no fixed schedule to plan around. After the baseline, Claude checks for new commits and scans changes regularly according to their risk and complexity. Duration isn't constant either, because it depends on the repository and on what the agent does.